A narrator-turned-producer at a small audiobook studio has generated sample chapters with a synthetic voice and wants to know how real people hear them. Her own ears are no longer reliable after a week of listening to the same clips, and she knows which version she built, which colors her opinion.

What fits her need is Woodstitch — Human TTS & Voice AI Evals, a plugin listed in the Claude marketplace on claude.com. TTS stands for text-to-speech, audio produced by software from written text. Through the plugin, paid human listeners judge a user's text-to-speech audio, and they judge it blind. For the producer, that means the verdict on her sample chapters comes from paid people listening under blind conditions instead of from her own tired, informed ear.